# Three Claude builds at Advantage Solutions, compared

Following an enterprise AI diagnostic in Q1 2026, the retail services company Advantage Solutions started rolling out Claude Enterprise in workforce operations, finance and corporate communications. Its purpose was to move manual hours into training and customer-facing work. Anthropic's case study of the company describes three builds that differ in origin, tool and maturity.

| | Event compliance check | Finance forecast automation | Store-routing model |
|---|---|---|---|
| Area | Workforce operations | Finance | Retail merchandising |
| Builder | Advantage Solutions | Ash Gupta, Director of Financial Planning and Analysis | One member of the retail merchandising team, as a weekend project |
| Tool | Claude Code, in part | Claude | Claude Code |
| What it does | Returns a verified compliance check in minutes from a photo of the demo cart setup | Assembles forecast slides, commentary and validation | Provides dynamic store routing |
| Earlier effort | 20 to 30 minutes per shift with highlighters and paper | About 10 hours a week | Not reported |
| Status in the case study | Being built | Running in under 30 minutes | Used in client pitches and piloted with current clients |

The results are of different kinds. The finance figure is a reported reduction that had already happened, and Gupta said the team now works on "finding the insight and driving the decision." The compliance figure, over 70,000 labor hours a year redirected to teammate training and floor presence, is a company projection for the event managers who oversee in-store product demos. The routing model faces clients: it was being piloted to sharpen their retail execution strategy, and Advantage was turning the prototype into a deployable solution.